An instructor preparing a .NET workshop wants a teaching demo that colours each streamed event from Claude by kind, so students can watch a reply being put together. The demo needs one branch per kind, and the instructor keeps writing names that are too long.

The Claude API C# SDK names the TryPick methods of `RawMessageStreamEvent` without the `Message`/`Raw` prefix. `RawMessageStreamEvent` is the item read from `client.Messages.CreateStreaming`, and a TryPick method checks its kind. There are six to branch on:

- `TryPickStart`
- `TryPickDelta`
- `TryPickStop`
- `TryPickContentBlockStart`
- `TryPickContentBlockDelta`
- `TryPickContentBlockStop`

Three names are short and three keep `ContentBlock`. A prefixed form such as `TryPickMessageStop` does not exist; `TryPickStop` is the method to call. Each branch follows the pattern `streamEvent.TryPickContentBlockDelta(out var delta)`, and all six belong in one loop, since every pass over the stream sends a new request.